Switching to a different phone number is the required next step in two situations during Claude account sign-up. One is when the user has already reentered the number and the texted verification code still has not come. The other is when the phone verification screen displays the error "Error sending code. Double check your phone number."